When a requested piece of internal communication matches no existing guideline, the instruction is to ask for clarification or more context about the desired format. Otherwise Claude is told to work out the communication type from the request, load the fitting guideline file from the `examples/` directory, and follow what that file says about formatting, tone and content gathering. These directions come from internal-comms, the example skill (a folder with a SKILL.md instruction file) on Anthropic's Agent Skills page.